**Giving each person their own credentials for Claude Platform on AWS**

To connect Claude Desktop on 3P to Claude Platform on AWS without passing a shared key around, let every person's own AWS credentials sign their requests. The setup happens in the IAM Identity Center console: build a permission set containing an inline policy, then assign both the permission set and the users who need access to the AWS account holding the workspace. People then authenticate through the organization's IAM Identity Center, with no AWS tools on their devices. This method is called AWS sign-in.